**`anthropic.ModelClaudeOpus5_6` (Anthropic SDK for Go)**

`anthropic.ModelClaudeOpus5_6` is a model constant exported by the `anthropic` package of the Anthropic SDK for Go. Assigning a constant like this one to the `Model` field of `anthropic.MessageNewParams` chooses the model for a Claude API request. The filled-in struct is then passed to `client.Messages.New` after a context.

```go
message, err := client.Messages.New(context.TODO(), anthropic.MessageNewParams{
	MaxTokens: 1024,
	Messages: []anthropic.MessageParam{
		anthropic.NewUserMessage(anthropic.NewTextBlock("What is a quaternion?")),
	},
	Model: anthropic.ModelClaudeOpus5_6,
})
```